`meeting.sharing_started` is the Zoom webhook event for the beginning of a screen share in a meeting, and `meeting.sharing_ended` is its counterpart for the end of one. This is how the webhooks reference of the Zoom plugin, a partner-built Claude plugin in anthropics/knowledge-work-plugins, describes them. The two are grouped with the other meeting events, so their names begin with `meeting.`.